A Claude Tag Bundle read through the Anthropic Terraform provider (public beta) always has a name, but it may lack a statement of its purpose. The name appears in `display_name`; the purpose appears in `description`, which comes back null if the Bundle has no description. Identifiers begin with the prefix `capp_` and are found in `id`. All three belong to the `items` entries of the `anthropic_beta_claude_tag_bundles` data source.